**Settings that a device doesn't keep between launches**

Allowed folders, allowed network hosts, and the availability of the Claude and Code tabs are absent from what Claude Desktop 2.7032.0 and later saves locally out of an Enterprise Admin Console configuration. One list is an exception and can be saved: **Disabled built-in tools**. The **Skip WebFetch domain check** switch, when turned on, can be saved too. The saved subset, applied at launch ahead of the current download, is the on-device configuration copy.